**Beta status of the Skills API and the Files API**

The Skills API and the Files API on Claude Platform have left beta, so neither needs an `anthropic-beta` header. Requests to them still carry an `anthropic-version` header and an API key. Claude Managed Agents endpoints are different: they remain in beta and require `anthropic-beta: managed-agents-2026-04-01`, while memory store endpoints use `agent-memory-2026-07-22`.